Claude Code Setup, a plugin that recommends Claude Code automations, begins by detecting what type of project it is looking at. It does so by examining `package.json`, language files and the directory structure. Once the project type is identified, the plugin generates targeted suggestions based on the specific tech stack. It is listed in the Claude marketplace on claude.com.